**Worked example: three findings through a Claude Security fix run**

Consider a fix run of the Claude Security plugin for Claude Code over three findings. `F1` (SQL injection in report export query) gets a patch. `F3` (path traversal in attachment download) is declined after one attempt. `F5` (SQL injection via sort parameter in note search) is declined with `confirmed` false.

**`F3.md`** says one attempt was made and that it did not pass the review by the panel of agents. It gives the reason, the `behaviour_unchanged` claim that the verifier marked `UNSURE`, and the original recommendation. If the verifier reviewed a diff, the rejected attempt's diffstat appears too.

**`F5.md`** takes the other wording. Because `confirmed` is false, it says the review found the finding not exploitable as the report describes at this revision, then gives the reason and the recommendation.

**Attack paths** reported by the panel's fresh reviewer appear in written and declined notes alike, each under its kind. `F3.md` lists the thumbnail-handler route under `still_reachable`. `F1.md` lists the unrelated command injection at `admin/diag.py:12` under `set_aside`, marked as not addressed by that unit.

**`PATCHES.md`**, the one-page index, lists `F1` as verified by a panel of agents, with no coverage caveat because its `untested` field is false. It lists `F3` with its attempt count and `F5` as not confirmed, each with the reason. The set-aside path and the apply instructions are there as well.

Suppose an earlier run had left `F3.patch` in `patches/`. The script `patch_artifacts.py` removes any `F<n>.patch` or `F<n>.md` that it did not write this time, so that stale patch is deleted and the folder matches its index. Any other file in the folder stays untouched.